Every search in Ingrid's hiking-trail tool returns route shapes and photos, and she worries that the results are too big to pass through the chat application to her map widget.

Hosts, the applications that render MCP app widgets inline in chat, cap the size of tool results. Anthropic's `build-mcp-app` skill in the `mcp-server-dev` plugin treats the problem in `references/payload-budgeting.md`. The file covers three topics: host tool-result size caps, the prune-then-truncate approach, and fetching heavy assets via `callServerTool`.

The third topic fits Ingrid's routes and photos. A widget can use `callServerTool` to call a widget-only helper tool, such as a geometry or image fetcher. The skill's instructions add that such a helper can be hidden from Claude's tool list by setting this `_meta.ui` key on the tool:

```
visibility: ["app"]
```